**Our log formatter re-wraps long lines, and we replay history from those logs. Now the Claude API returns a 400 saying "cannot be modified". Related?**

Very likely. That error is `thinking_modified`, a separate 400 in preserved thinking, the feature that lets you send Claude's earlier `thinking` blocks back on later requests. It is returned when a replayed block's text differs from what the API originally returned. Re-wrapping counts as a difference, and so do truncating and summarizing.

Any store that trims or reformats thinking text can cause it. Keep the formatted version for people to read, and separately store each thinking block byte for byte as returned. Replay only that exact copy.